# Welcome note for an engineer taking over MCP tunnel certificates

You are inheriting a Claude Enterprise MCP tunnel that uses our own certificates, meaning that our certificate authority (CA) issues the server certificate. Here is what the job involves.

**The calendar is yours.** Nothing renews a server certificate that we issued. If the expiry date passes, requests fail, so put that date where you will see it. Tunnels on which the setup component issues the server certificate work differently: there you check that renewal runs, and the manual tasks below don't apply.

**A renewal goes in this order:**

1. Issue a new `tls.crt` and `tls.key` from our CA, meeting the server certificate requirements.
2. Check the pair, and stop if it doesn't pass.
3. Write both files to every install.
4. Read the `mcp-proxy` log to see that the proxy reloaded.

**Never skip step 2.** The proxy has no way to notice a certificate that the tunnel doesn't trust, so the stack can look healthy while each request fails. The check has two parts: confirm that the CA is active, then test the certificate and its key with OpenSSL 3.

**Read the documented commands with their defaults in mind.** Unless a step says otherwise, Helm commands assume `values.yaml` and the name `mcp-tunnel`, and Docker Compose commands run in the install's deployment directory. For an install with another install name, substitute that name for `mcp-tunnel` in every step and command, also on linked documentation pages. For installs deployed with Argo CD or `kubectl apply`, Kustomize included, use the Helm instructions wherever the tool has none of its own.